**Tutorial: letting Claude Code revise your application's prompts for Claude Opus 5.6**

This tutorial assumes a coding agent that calls the Claude API directly and currently uses prompts written for Claude Opus 5.5. If your prompts target an earlier model, read the Claude Opus 5.5 prompting guide before continuing.

**Step 1. Observe before editing.** Run your existing prompts unchanged on `claude-opus-5-6`. The recommended migration keeps Claude Opus 5.5 prompts as they are and alters them only where you see a behavior that the Claude Opus 5.6 prompting guide describes.

**Step 2. Start the update in Claude Code.**

```text
/claude-api update my prompts for claude-opus-5-6 using https://platform.claude.com/docs/en/build-with-claude/prompt-engineering/prompting-claude-opus-5-6. Only fix behavior that I confirm.
```

The final sentence restricts changes to behaviors that you confirm. The edits target your application's prompts. Claude Code constructs its own requests and prompts, so the patterns don't need to be added to Claude Code itself.

**Step 3. Confirm what you saw.** Suppose your logs show the agent calling tools before saying what it intends, which Claude Opus 5.6 can do in agentic coding. The matching system prompt addition is:

```text
Before you start, tell the user in a sentence or two what you plan to do. While you work, give the user a short update alongside your next tool call whenever you start a major new part of the work, change your plan, or launch something slow.
```

**Step 4. Weigh the cost.** With this text, Anthropic's testing showed the model reliably stating its plan first while using about 10 percent more output tokens.